**How to run a periodic operations review for Claude Platform on AWS**

Claude Platform on AWS gives an AWS account access to the Claude API on Anthropic-managed infrastructure. Its operational information sits in several places, and a review visits each in turn.

1. **Open the Claude Console.** Start from the AWS Console, since that is how customers of this offering sign in. The Claude Console (platform.claude.com) shows your workspaces along with usage and cost.

2. **Interpret the cost.** Pricing for this offering is stated in Claude Consumption Unit rates. Use the Claude Platform on AWS pricing information, which lists those rates, when you compare observed spending with a forecast.

3. **Go to AWS Marketplace for commercial matters.** Questions about the subscription itself or about billing belong there (aws.amazon.com/marketplace). AWS is the party that invoices you, even though Anthropic operates the models.

4. **Check your models against the deprecation list.** Older Claude models do not stay available indefinitely. As safer and more capable ones launch, Anthropic regularly retires earlier models. All API deprecations are published, together with recommended replacements. Write down the models your applications call, look each one up, and schedule a move to the recommended replacement for any that appear.

A short rule helps route questions during the review: "how much did we use, and in what workspaces?" goes to the Claude Console, "how is our subscription billed?" goes to AWS Marketplace, and "what should replace this retiring model?" goes to Anthropic's model deprecations list.